**Labeling new threads as workflow, advisor or subagent**

A monitoring view for Claude Managed Agents wants to tag each new thread by origin. A thread made by a workflow run is recognized by a non-null run id, an advisor consultation by the thread name `anthropic.advisor`, and the remaining case is a subagent thread spawned in a multiagent session. All three are announced by `session.thread_created`. The run id is found in its `workflow_run_id` field, which is `null` unless a workflow run created the thread.